After comparing models, an animation studio settles on Claude Opus 5.6 for its storyboard assistant. Frame renders take minutes, and directors want to keep giving notes during them. What remains is choosing where to run it.

Async tools on the Messages API cover the need: the application answers the render call with a `tool_result` block whose `status` is `"running"` and sends the result once it's ready. Claude Opus 5.6 supports them on these platforms:

- Claude API
- Claude Models on Google Cloud (Anthropic managed and Google managed)
- Microsoft Foundry (hosted on Anthropic)
- Claude Platform on AWS
- Amazon Bedrock (bedrock-runtime), through InvokeModel only, not Converse, and not in AWS GovCloud

Claude Opus 5.6 isn't listed for async tools on Amazon Bedrock or on Microsoft Foundry (hosted on Azure). Both of those list Claude Opus 5.5 if the studio has to deploy there.